The Feedback part of each task entry in the Claude Cookbook "Tool evaluation" report holds the agent's critique of the tools it was given. In the sample report (Python notebook, September 10, 2025, model set to `claude-sonnet-4-6`), the agent called the name "calculator" clear and descriptive. It faulted the tool for having no description and the `expression` parameter for being poorly documented. Its recommendations were to document the supported operations and functions and to include examples of valid expressions.